**Reusing a Create a Memory request body on Google Cloud**

A JSON body written for creating a memory on the direct Claude API needs no reshaping for Google Cloud (Anthropic managed). A memory is a text document at a path inside a memory store, so the body states two things: the text to save and where to save it. Anthropic's curl example for the beta Create a Memory endpoint sends this payload on both platforms:

```bash
-d '{"content": "content", "path": "/P"}'
```

The text belongs in the field named `content`, and the location, which begins with `/`, belongs in `path`.